A response from the Claude Messages API may show a file being written and then a shell command that runs it. That sequence is how the code execution tool handles Python: the file operations sub-tool produces the code, and a Bash command executes it. Nothing has to be set up for the interpreter, because the code execution container ships with Python already installed.